Employees at a software agency keep asking their team lead about time off and travel rules, which are written up in the company wiki. He would like to know which wiki-style tools an HR assistant can be connected to.

The HR plugin in Anthropic's knowledge-work-plugins repository calls this category knowledge base. It includes servers for Notion and Atlassian (Confluence), and it lists Guru and Coda as other options.

Plugin files write the category as `~~knowledge base`, a placeholder for whichever tool the user connects. A wiki in Notion or Confluence matches an included server. With Guru or Coda he would use one of the other options, which is possible because any MCP (Model Context Protocol) server in the category works. The plugin also has a `/policy-lookup` command, which finds and explains company policies on PTO, benefits, expenses, travel and remote work.